Why would a trivial question to Claude Fable 5.2 take a while to get going, or cost more than it seems it should? The likely cause is thinking: from `high` upward, the model thinks before nearly all of its replies, and a reply to a greeting is no exception. The setting responsible is effort, which governs thinking, tool calls, turn duration, and token use. Reducing effort for the simple turns is the recommended response.